Most pull requests at Mateo's startup are small styling changes, but a few touch payments code. He wants the risky ones reviewed with tougher instructions and a stronger model, without maintaining two separate reviewers.

In the Claude Agent SDK, a factory function that returns an `AgentDefinition` (the object describing a subagent) can vary both the prompt and the model by condition. The `model` field accepts aliases such as `"opus"` and `"sonnet"`, so high-stakes strict reviews can use a more capable model. This TypeScript reviewer is limited to Read, Grep and Glob:

```typescript
import { type AgentDefinition } from "@anthropic-ai/claude-agent-sdk";

function createSecurityAgent(securityLevel: "basic" | "strict"): AgentDefinition {
  const isStrict = securityLevel === "strict";
  return {
    description: "Security code reviewer",
    prompt: `You are a ${isStrict ? "strict" : "balanced"} security reviewer...`,
    tools: ["Read", "Grep", "Glob"],
    model: isStrict ? "opus" : "sonnet"
  };
}
```

In Python, the model line reads `model="opus" if is_strict else "sonnet"`.